**Q: I'm writing a thin HTTP wrapper around the Claude API's Create Tunnel call. Which Anthropic headers does it take, and is there one for a workspace?**

`POST /v1/tunnels` accepts three:

- `anthropic-version`, an optional string. A sample value is `2026-10-21`.
- `anthropic-beta`, an array of beta values. For the Tunnels API it must carry `mcp-tunnels-2026-06-22`.
- `anthropic-workspace-id`, an optional string, which is the workspace header you asked about.

Although `anthropic-beta` is typed as optional, the Tunnels API requires it with that value, so have your wrapper always send it. The Tunnels API is in research preview and may change without a deprecation period.